A purchasing officer at a hospital supply firm sent a vendor a draft agreement and received a revised copy with no marked edits. She needs to know what is different before anyone signs. The `compare-contract-versions` skill in Propper, an e-signature plugin listed in the Claude marketplace, is meant for this case. It compares two versions of the same agreement and reports exactly what changed. The report covers clauses that were added, removed or reworded. It also covers altered amounts, dates and party names, as well as renumbered sections. Her original draft and the vendor's revision are two versions of one agreement, so a changed price or a dropped clause is the kind of difference the skill reports.